# Troubleshooting: 400 error after editing a Claude Fable 5.2 agent's system prompt

**Symptom.** An agent on the Claude API runs Claude Fable 5.2 at `medium` effort and sometimes stops before its task is done. The team adds persistence instructions to the system prompt, resumes stored conversations, and receives 400 errors.

**What was right.** The new instructions match the guidance for this model. Effort is the setting for how much the model thinks and works per turn, and Claude Fable 5.2 is more likely to stop early at lower levels. Agentic work at `low` or `medium` should carry system prompt text that tells the model to finish the whole task. The suggested text opens this way:

```text
# Finishing work
Please avoid stopping while you still owe work the user asked for. Be persistent and do not stop unless needed.
```

**What went wrong.** Claude Fable 5.2 requests are subject to a prefix check, and a request that fails it gets a 400 error. A stored conversation that is resumed after a change to `system`, `tools`, or an earlier message can fail this check. Here the team changed `system` for conversations that already existed.

**Fix.**

1. Ship the edited system prompt to new conversations only. The same rule covers edits to tool descriptions and the removal of lines from the system prompt.
2. Resume each stored conversation with the `system`, `tools`, and earlier messages it already had.
3. To give a conversation in progress the new instructions, place them in the newest turn.
4. As an alternative where mid-conversation system messages are available, append a system message with the instructions to the conversation.